**Q: Any industry interest in ARIA after the Built with Opus 4.7 hackathon?**

There was. According to Anthropic's June 15, 2026 article on the hackathon winners, companies working on exactly the problem that ARIA addresses reached out about the project after the results were announced. ARIA (Adaptive Runtime Intelligence) is an AI system for factory maintenance built by Idriss Benguezzou and Adam Hnaien. It aims to capture an experienced maintenance engineer's instincts, continuously watching factory machines and generating custom diagnostics and repair plans when trouble appears. The project won the Best Use of Claude Managed Agents prize. The passage reporting the outreach doesn't name the companies or describe what came of it.